**Q: I'm pretty new to this. I uploaded a PDF to the Claude API and got back a string like `file_011CNha8iCJcU1wXNR6q4V8w`. What is that, and do I need to hang on to it?**

That string is the file ID. When you upload a file to the Files API, the part of the Claude API that stores files, Anthropic stores the file and returns an ID that identifies it.

You do need it, so keep it on your server. Your app sends that ID in every later request about the file, in place of the file itself. If you uploaded an employee handbook, for example, each employee question about vacation days or parental leave goes out with that same ID, and the API uses it to give Claude the handbook.